**Questions a new contributor asks about `merchant_agent_runtime`**

*Where is the code?*
The package sits in `merchant-agent/runtime-messages-api` in Anthropic's `commerce-agents` repository. `MerchantAgent`, including its constructor, `stream_turn` and `update_memory`, is in `orchestrator.py`. The loop behind `run_analysis` is in `analysis.py`, which holds `build_analysis_delegate` and `AnalysisRunner`.

*Is there an application that uses it?*
Yes. The four example APIs are host applications around the package, and `examples/demo_common/merchant.py` is the file to read.

*Which constructor arguments can be left out?*
`memory_store`, which takes a `commerce_common.memory.MemoryStore`, and `client` are optional. Without them, construction passes the deployment's `MerchantBackend`, a skills directory and a config:

```python
agent = MerchantAgent(
    backend=your_backend,
    skills_dir=Path("merchant-agent/skills"),
    config=MerchantAgentConfig(brand_name="Your Store"),
)
```

*How does the default client authenticate?*
It reads `ANTHROPIC_API_KEY` from the environment, or a token and base URL. `docs/deployment.md` is the reference for passing your own `client`.

*Do the tests need an API key?*
No credentials are required, since `commerce_common.testing.FakeClient` scripts the model:

```bash
pytest merchant-agent/runtime-messages-api/tests
```

*Where are the safety gates?*
They live in two other packages, `merchant_agent` and `commerce_common`. The gates are approval, fencing, provenance, guardrails and memory validation, and `docs/safety.md` lists them. For approval, the mark is made by host code that writes `state.approved_change_ids` on the `MerchantSessionState` kept for the session.